**Where does Claude Mythos 5.1 land on price next to the other Claude models, and does batching close the gap?**

Among these five models it has the highest base price. Rates are input / output per million tokens (MTok):

| Model | Base price |
| :-- | :-- |
| Claude Mythos 5.1 | $10 / $50 |
| Claude Fable 5.2 | $8 / $40 |
| Claude Opus 5.6 | $4 / $20 |
| Claude Sonnet 5.6 | $2 / $10 |
| Claude Haiku 5.5 | From $0.10 / $0.50 |

Batch API requests are discounted 50% on input and output, which brings Claude Mythos 5.1 to $5 / $25. That is still above the unbatched price of Claude Opus 5.6. Using Claude Mythos 5.1 also requires your organization to be verified through one of Anthropic's verification programs.